**A permanent switch to the ordinary tools on resume**

A resumed Claude Code session may switch permanently to the ordinary tools. This became the usual result, replacing a refusal, in release 2.1.339 of December 7, 2026. It happens when two conditions meet: the session being resumed is a Code Mode session, and Code Mode is off where you resume it.